**Custom timeout, proxy and transport retry on one Claude client**

A timeout of `60.0` with `connect=5.0`, traffic sent through a proxy, and one retry at the transport level can all be set on a single client in the `anthropic` Python SDK 1.x:

```python
import httpx2 as httpx  # 0.x had: import httpx
from anthropic import Anthropic, DefaultHttpxClient

client = Anthropic(
    timeout=httpx.Timeout(60.0, connect=5.0),
    http_client=DefaultHttpxClient(
        proxy="http://proxy.example",
        transport=httpx.HTTPTransport(retries=1),
    ),
)
```

As the comment marks, only the top import differs from 0.x. The timeout goes to `Anthropic` directly, while the proxy and the retrying transport are arguments of the SDK's `DefaultHttpxClient`.